The display setting for progress updates, `thinking.display` with the value `"updates"`, belongs to the Messages API alone. It's a beta option that reveals the short notes that supported models such as Claude Opus 5.5 write between tool calls. Managed Agents has no equivalent, for a structural reason: an agent has no `thinking` field, which leaves nowhere to set `display`. To follow the progress of an agent in Managed Agents, use session events.